**Briefing: what to expect from the internal-comms company newsletter guide**

*Purpose.* The file `skills/internal-comms/examples/company-newsletter.md`, in Anthropic's anthropics/skills GitHub repository, gives Claude instructions for a newsletter that the whole company will read. The update sums up the company's past week or month.

*Layout.* The guide's example format uses four headings, each beginning with an emoji code: ":megaphone: Company Announcements", ":dart: Progress on Priorities", ":pillar: Leadership Updates" and ":thread: Social Updates". Under the priorities heading, bullets for areas hold nested bullets for sub-areas.

*Links.* An ideal newsletter, according to the guide, carries lots of them. They lead to very relevant documents in Google Drive and to prominent Slack messages from executives or in announce channels, and the text may perhaps refer to emails that went to the whole company. The aim is to highlight significant things that have happened.

*Exclusions.* Three kinds of content are to be avoided. Team updates that are overly granular are left for 3Ps, where the guide says to save them. Information that matters only to small groups is omitted. Duplicate information, meaning what has already been communicated, is omitted too.

*Missing tools.* The guide lists tools for Claude to try, among them Slack, email and the calendar. Where access is lacking, Claude can tell the user directly that granting it would lead to better responses. A user who has connected none of them may be asked what the newsletter should cover, and Claude's task is then mostly to polish that input and fit it to the newsletter format.